Approve Connector Request is a `POST` endpoint in the Claude platform's beta Connector Requests API. It approves the organization's Connector Request for one directory connector, which has two effects: the connector is enabled for the organization, and every member waiting on it is approved. The `directory_connector_id` in the path says which connector is meant.

```
POST /v1/organizations/connector_requests/{directory_connector_id}/approve
```